# How to inventory active Claude Code plugins across a fleet

Build the inventory from the OpenTelemetry event `claude_code.plugin_loaded`. Claude Code logs it once for each enabled plugin when a session starts. Its complement, `claude_code.plugin_installed`, records the install action itself.

**1. Export events.** Events travel over the logs protocol, so set a logs exporter:

```bash
export CLAUDE_CODE_ENABLE_TELEMETRY=1
export OTEL_LOGS_EXPORTER=otlp
export OTEL_EXPORTER_OTLP_PROTOCOL=grpc
export OTEL_EXPORTER_OTLP_ENDPOINT=http://localhost:4317
claude
```

**2. Group by provenance.** The `plugin.scope` attribute places each plugin in one of five categories: `"official"`, `"community"`, `"org"`, `"user-local"` or `"default-bundle"`.

**3. Group by how the plugin was switched on.** The `enabled_via` attribute takes `"default-enable"`, `"org-policy"`, `"admin-install"`, `"seed-mount"` or `"user-install"`. A value of `"admin-install"` marks a plugin set to required or auto-install in **Organization settings** on claude.ai. Before v2.1.246, Claude Code reported those plugins as `"user-install"` or `"seed-mount"`, so sessions on older versions land in those groups.

**4. Record what each plugin adds.**

| Attribute | Meaning |
| - | - |
| `has_hooks` | The plugin contributes hooks, through hook configuration or as a mod |
| `has_mcp` | The plugin contributes MCP servers |
| `host_owned_mcp` | `true` when the SDK host manages the plugin's MCP connections and Claude Code skipped reading the plugin's MCP server configuration, `false` otherwise |
| `skill_path_count` | Skill directories declared |
| `command_path_count` | Command directories declared |
| `agent_path_count` | Agent directories declared |

The three counts measure directories that the plugin declares, so label them as directories on a dashboard.